Running real shell commands just to see a counter go up seems wasteful to Marguerite, a site reliability engineer. Her Claude Code mod, a plugin with a `tool.call` hook that fires when a tool is used, counts those calls, and she wants to exercise it without any tool executing.

Inside a mod test, she can answer each tool call in Claude Code's place. The line `on('tool.call', () => ({ result: 'ok' }))` supplies the result, so no tool runs. She then fires calls with `$.tool.call`, and the mod's own hook sees them:

```typescript
import { test } from 'claude-code/testing'

test('fires two tool calls', async ($, on) => {
  on('tool.call', () => ({ result: 'ok' }))
  await $.tool.call({ tool: 'Bash', command: 'ls' })
  await $.tool.call({ tool: 'Read', file_path: 'README.md' })
})
```

She runs it with `claude plugin test` from the mod's directory. Mods need Claude Code v2.1.287 or later.